**My prompt writes a memory store, and my eval then tests lookups against it. Is grader noise the only noise I need to worry about when I tune that prompt?**

No. When you hill-climb a Claude-powered app (run a fixed eval, change something, run again), some flows put a stochastic generation step between the thing you edit and the score. Your prompt builds an artifact, such as a memory store, a retrieval index or a synthesized corpus, and the eval scores reads against what was built. That build has run-to-run variance of its own: the same prompt can produce a better or worse store on different runs. This build variance is separate from the noise of scoring, and it can be the larger of the two, so measure it before you start tuning.